**Q: Our inference gateway already authenticates everyone. Can a Claude Desktop on 3P plugin marketplace reuse that sign-in? We send an `x-api-key` today.**

It can reuse the sign-in, but not that key. Host a `url` marketplace (one served over HTTPS) on your gateway or bootstrap server and set `credentialKind` to `"inferenceCredential"`. The marketplace is then private to signed-in members with no separate credential.

Claude Desktop sends a credential only to those two origins. A gateway gets the same `Authorization` bearer used for inference, and an API key sent as `x-api-key` doesn't work. A bootstrap server gets the bootstrap sign-in token or your `bootstrapHeaders` and `bootstrapHeadersHelper` headers. When there's no credential to send, Claude Desktop makes no request at all, and the diagnostic report gives the reason.